An artifact shared across a whole organization on a Team or Enterprise plan can surface in a browsing page that coworkers see on the web and in the Claude desktop app. That page is Explore, which is in beta. If you would rather people reach your Claude artifact only through its link, switch off the Show on Explore setting, found in Share.